Ubuntu 24.04 LTS is the operating system of a Claude Managed Agents (beta) cloud sandbox, the isolated container that Anthropic hosts for a `cloud` environment. It runs on the x86_64 architecture, also called amd64. Memory goes up to 8 GB and disk space up to 10 GB. These specifications describe cloud sandboxes only; a self-hosted sandbox runs on the developer's infrastructure with whatever the worker provides.